A podcast producer has dozens of recordings stored with her editing service and cannot remember which one holds last spring's conversation with a beekeeper. She must locate it, recall what was discussed, and write the episode description. The Descript plugin for Claude covers this with its search and summarize feature, which has three parts. It finds recordings in the user's Descript drive, it summarizes what was said, and it drafts show notes from the transcript. The producer can ask Claude for each in turn: find the recording, summarize the conversation, then draft the notes. Among the tools the plugin lists are `search_drive` and `export_transcript`.